**Total beginner: is there an official guide to writing good prompts for Claude?** *So far I've been guessing at wording and hoping. I picked Claude Haiku 5.5 for sorting support tickets.*

There is, and it's called Prompting best practices. Anthropic's guide holds two kinds of advice: general prompting guidance, and guidance that is specific to particular Claude models. As a newcomer, read the general advice first, since it isn't tied to one model. Then look through the model-specific advice for anything that bears on the model you chose. While you read, you can try the ideas out in the Claude Console at https://platform.claude.com/, where prompts can be written and tested in a browser.